The `"experimental"` key in a Claude Code plugin manifest is where `themes` and `monitors` should be declared, as of version 2.1.129. Declaring them at the top level of the manifest still works. However, the `claude plugin validate` command warns about top-level declarations of these two entries.

```
"experimental": { ... }
```